A commercial laundry's route-planning server rejects anonymous callers. The TypeScript developer connecting a Claude agent to it, and a colleague building a Go version, both need to know what to install and where the login details go.

They are wrapping a Model Context Protocol (MCP) server as custom tools for Claude Managed Agents (beta), with a self-hosted sandbox worker as the MCP client. Credentials for the server are configured on what gets handed to the MCP transport, and the option's name depends on the language.

For TypeScript, run `npm install @modelcontextprotocol/sdk` and set `requestInit`. For Go, run `go get github.com/modelcontextprotocol/go-sdk` and set `HTTPClient`. A Python worker configures the `http_client` it passes to the transport. Each MCP SDK is installed next to the Anthropic SDK, and a transport built without the option connects unauthenticated.